# How to connect Claude Code to Asana's V2 MCP server

Asana is a work management platform for tasks, projects and goals. The Asana plugin in the anthropics/claude-plugins-official repository links Claude Code to it through Asana's V2 MCP server. The setup is done once and has three stages.

**1. Register an OAuth app.** Open the Asana developer console at https://app.asana.com/0/my-apps and create a new app. In its **OAuth** settings, add this Redirect URL exactly as written:

```
http://localhost:8080/callback
```

Copy the two credentials that the app gives you, the Client ID and the Client Secret.

**2. Add the server.** Run the following in your own terminal, with your Client ID in place of `YOUR_CLIENT_ID`:

```bash
claude mcp add --transport http \
  --client-id YOUR_CLIENT_ID --client-secret \
  --callback-port 8080 \
  asana https://mcp.asana.com/v2/mcp
```

Leave `--client-secret` without a value. Written that way, the flag brings up a hidden prompt, and the Client Secret is pasted there. The secret is then kept in your operating system's keychain.

**3. Authenticate and check.** The first time the server is used, Claude Code opens your browser on Asana's consent step, and you approve it. Next, run `/mcp` and confirm that `asana` appears as **connected**. Finish with a real request, for example "list my Asana workspaces".